Going on leave, a shop owner wants to pause the script that alerts him about supplier emails. His plan is to comment out the whole file and restore it later.

His script is a listener in the email-agent demo of Anthropic's claude-agent-sdk-demos repository, meaning an event-driven TypeScript file, and its exported `config` already has a switch. The `ListenerConfig` type has four required fields and one optional one:

- `id`: a unique identifier for the listener
- `name`: a human-readable name
- `enabled`: a boolean saying whether the listener is active
- `event`: the `EventType` to listen for
- `description` (optional): what the listener does

Setting `enabled` to `false` marks it inactive while the code stays intact:

```typescript
export const config: ListenerConfig = {
  id: "supplier_alerts",
  name: "Supplier Alerts",
  description: "Notify about supplier emails",
  enabled: false,
  event: "email_received"
};
```

On his return he sets it back to `true`.